Submitting the same identity token twice to obtain Claude API access tokens fails when that JWT includes a `jti` claim. Workload Identity Federation, which trades identity provider JWTs for short-lived Anthropic tokens, allows such a token only one exchange by default. To confirm the diagnosis, open the Claude Console's authentication history at `platform.claude.com/keys/workload-identity?tab=history` and look for the reason `jti_reused`.